**Why a first SSH connection to a marketplace host is refused**

Claude Code will not trust an unfamiliar SSH host on your behalf when it clones a plugin marketplace, the catalog that plugins are installed from. You have to accept the host's fingerprint yourself, one time, in a terminal:

```shell
ssh -T git@github.com
```

After that, repeat the marketplace add. The refusal comes from the `StrictHostKeyChecking=yes` option that Claude Code uses for these clones. Until the key is accepted, a clone from a host you haven't connected to before stops with `SSH host key is not in your known_hosts file`.